**Getting the SCIM URL and token in Claude for Government**

*Q: Where do I get the SCIM endpoint and token for Claude for Government? Can I look the token up again later?*

Both come from the web portal's tenant view, which tenant administrators reach through Switch to tenant view in the footer. On Identity and access, open SCIM provisioning. Copy the SCIM base URL, then select Generate token.

As for looking it up later, no: the token is shown only once. Copy it while it is on screen and before you select Done. You need both values, the base URL and the token, for your identity provider's provisioning settings, which is where the connection for directory sync (SCIM provisioning) is completed.